**Q: We've run pilots of plenty of tools. Am I right that Anthropic's state and local government webinar on Claude Code deals with getting past the pilot stage, and not just with use cases?**

You are right; it covers both. Anthropic's webinar "Claude Code for State and Local Governments" presents Claude Code, the company's agentic coding tool, as fitting state and local engineering in four areas: legacy comprehension and documentation, test generation, safe targeted changes, and new-service delivery. On scale, the session discusses how terminal-based, repo-local deployment can help agencies move beyond pilots. That phrase reflects how the tool runs in a developer's terminal and works directly on the repository in front of them. A third listed topic is how to get started.